**Q: With `"first-wins"` in Claude Code, a lower-ranked policy file is ignored completely, correct? Then why is its sandbox lock still on?**

It isn't ignored completely. Claude Code reads certain cross-source keys from every admin source, whether `managedSourcesBehavior` is `"first-wins"` or `"merge"`. Admin sources are remote settings, MDM or OS-level policy, and managed settings files.

Examples of cross-source keys include the sandbox locks, `forceRemoteSettingsRefresh`, and the per-variable `env` merge. The sandbox locks are `sandbox.network.allowManagedDomainsOnly` and `sandbox.filesystem.allowManagedReadPathsOnly`, and a `true` in any admin source turns the lock on. That explains your case: the file wasn't selected, but its lock applies.

The HKCU registry is excluded from this cross-source reading, since it's user-writable and isn't an admin source.